**Some of our Claude Managed Agents sessions picked up my Terraform change to the agent and others ignored it. What decides that?**

It comes down to how each session names the agent. A session that gives only the agent's ID uses the latest version. One that also gives a version stays on that version, whatever you apply afterward.

Versions come from your applies. With the Anthropic Terraform provider, every change to an agent (`anthropic_beta_agent`, a type that calls a beta API) publishes a new version. The `version` attribute begins at 1 and increases with each apply that changes the agent. If your change moved the agent from version 3 to a newer one, sessions that named version 3 kept the old definition, while those naming only the ID use the new one.